**Add the CA** is the task an Owner (Owner or Primary Owner) performs when a supplied certificate authority (CA) is missing from the correct tunnel's page during a Claude Enterprise MCP tunnel domain or ID correction. It concerns installs that supplied their own CA or server certificate, and it makes the correct tunnel trust the CA. The correct value is deployed afterward. A CA shown as revoked there is replaced, not added. Research preview tunnels need release 3.0.0 or later.